Three teams at a logistics firm each own a specialist agent, and each specialist reports back in its own style. The platform lead, Aisha, is converting them into tools for the main agent and needs to decide what they should return.

In Anthropic's single-agent-loop-kit repository, step 4 of the skill gives every subagent called as a tool the same response shape. It is defined in `templates/subagent_response.schema.json` and holds four things:

- the conclusion
- the data it was based on
- the actions the subagent took
- its confidence or caveats

One of Aisha's teams also emits events that update the screen. The kit keeps those out of this object: events for the UI travel on a separate channel. The wrapper tool later validates each reply against this schema before the main agent sees it.